**I'm retiring an old agent. I figure any schedules pointing at it will log an error and pause, so I can repoint them afterward. Right?**

That plan would lose the schedules. In Claude Managed Agents (beta, header `managed-agents-2026-04-01`), retiring a scheduled deployment's agent archives the deployment, which is terminal: it can no longer be modified. The timing depends on how you retire it. Archiving the agent archives the deployment automatically in the same operation. Deleting the agent takes effect at the next scheduled trigger, which detects the missing agent and archives the deployment then.

In both cases no deployment run is recorded, so there is no failed run to alert on, and no further sessions are created. Sort out those deployments before touching the agent.